A hobbyist writing her first Zoom bot for Windows has created a settings file with her token and meeting number. She is unsure how to make it part of the Visual Studio project and have it copied to the output folder.

The zoom-meeting-sdk-windows skill, in the Zoom plugin of Anthropic's knowledge-work-plugins repository, specifies the entry for Zoom Meeting SDK for Windows projects. The file, `config.json`, goes into the `.vcxproj` project file as a `<None>` item with `CopyToOutputDirectory` set to `PreserveNewest`:

```xml
<ItemGroup>
  <None Include="config.json">
    <CopyToOutputDirectory>PreserveNewest</CopyToOutputDirectory>
  </None>
</ItemGroup>
```

This entry is the first of the skill's requirements for `config.json`, which holds `sdk_jwt`, `meeting_number` and `passcode`. The skill also wants the file placed in a "Config" filter in `.vcxproj.filters` and easily editable from Solution Explorer, Visual Studio's project file panel.